Priya builds websites as a freelancer and likes to steer her laptop's coding session from a browser on another computer. One afternoon the link is down, and the laptop's terminal reads:

```text
Remote Control could not verify the signed-in account — run /remote-control to reconnect
```

Remote Control is the Claude Code feature that lets claude.ai/code or the Claude app for iOS and Android act as a window into a session running locally. This account message is related to another one, `Previous session is unavailable — run /remote-control to start a new one`, and both are fixed in the same way.

Priya goes to the Claude Code prompt on the laptop and runs `/remote-control`. Claude Code then starts a new Remote Control session under the login that is current on that machine.